To limit how long a new Claude API key or Admin API key lasts, set its expiration at the moment you create it. The Claude Console's API keys and Admin keys pages offer three kinds of choice: a preset, a custom duration, and Never. Nothing changed for keys made before this feature arrived on July 8, 2026.